The entry-point inventory of the Claude Security plugin's Early Reachability Audit covers network listeners together with their message handlers, IPC endpoints, and inputs that are processed automatically on arrival. For client or agent software it also covers paths that run on receipt without any action by the victim. Entry points that exist only under some configuration belong on the list as well, for example a listener that an option starts.